“This subscription couldn’t be linked” means you should contact your account team and supply the Azure subscription ID. Claude Platform's Verification Portal can show it after verifying access to the subscription. A different message at the same stage, “Claude usage in this subscription is already linked somewhere else”, calls for linking once more and contacting the account team if it repeats. If your own customers use Claude through your product, don't make that extra attempt; go straight to the account team.